**Q: When Claude Code on desktop builds my web app, do I still have to open it in a browser myself and type out what looks broken?**

No. Since the update Anthropic announced on February 20, 2026, Claude Code on desktop can start your dev server (the local server that runs your app during development) and show a preview of the running app inside the desktop interface. Claude looks at the webapp's UI, reads the console logs, catches errors and keeps iterating on the code. Anthropic says this removes the need to switch over to a browser and manually describe to Claude what you are seeing.